**After tightening a KMS allowlist, requests return 400**

Picture a team that restricts its key management service to a short IP allowlist that omits Anthropic. Claude Platform requests that depend on the customer-managed encryption key (CMEK) now fail, even though nothing may be wrong with the key. Adding Anthropic's published IP addresses to the service's network rules is the remedy, and the same holds for a KMS firewall. Anthropic support is the place to turn if the rules seem right already. The error code in this case is `cmek_key_network_blocked`.